Wei's company reaches Claude in two ways: one service calls the Claude API directly, and another uses the Anthropic SDK's client for Amazon Bedrock. Both send traces to the same backend, and Wei has been tagging spans by hand to tell where each request went.

The `server.address` attribute on the Anthropic SDK's OpenTelemetry request spans already records the destination. It is a string that holds the host of the client's base URL. By default that host is `api.anthropic.com`. On a cloud platform's client, the value is that platform's host instead.

Wei groups his latency chart by `server.address`. Requests from the default client fall under `api.anthropic.com`, and requests from the Amazon Bedrock client fall under that platform's host. Because the value follows the base URL, a client configured with a different base URL reports that URL's host.